Halfway through a terminal session, a student working on a class project realizes that Claude Code asks before every file change. She wonders whether she has to quit and start over to make it stop.

She doesn't. Her session is in Manual mode, the Claude Code permission mode in which Claude asks before most edits. Pressing `Shift+Tab` once from Manual mode moves the running session into `acceptEdits` mode, where Claude creates and edits files in the working directory without prompting.

For her next session, she can skip the keystroke and begin in that mode from the command line:

```bash
claude --permission-mode acceptEdits
```

Either route leads to the same mode, and the status bar shows `⏵⏵ accept edits on` once it is active.